**How the settings map to the lessons in "Configuring Claude: Guidance for Enterprise Admins"**

Anthropic's webinar "Configuring Claude: Guidance for Enterprise Admins" names the settings that matter most when an administrator first sets up a Claude Enterprise org, meaning the organization's own Claude Enterprise setup. The list begins with SSO (single sign-on) and SCIM (System for Cross-domain Identity Management), together with roles and permissions. It continues with connectors, skills and plugins, then model defaults and data settings, and ends with the per-product settings for three products: the Claude app, Cowork and Claude Code. The later items on that list line up with two of the webinar's lessons, one on defaults and one on extending Claude.

| | Choosing org defaults | Extending Claude's abilities |
|---|---|---|
| Settings involved | Model defaults and data settings | Connectors, skills, plugins and per-product settings |
| What the webinar covers | The default model, model access and data retention | Which connectors, skills and plugins to enable first |
| Also included | The settings that matter most for solid governance | What to configure in the Claude app, Cowork and Claude Code |

The lesson on defaults deals with choices made for the org as a whole, such as which model is the default. The lesson on extending Claude is partly about priority, since it addresses what to turn on first, and partly about configuring each of the three products.

A further lesson is about avoiding common mistakes. It covers the setup issues that Claude Enterprise admins hit most often and how to prevent them.